In-house counsel at a manufacturing company needs to read one particular conversation. A manager started a Cowork session on her phone, and the lawyer has the identifier of that session. What he lacks is the actual exchange of messages.

His company is a Claude Enterprise organization, so Anthropic's Compliance API can return it. The endpoint for a single transcript takes the session's identifier in its path:

```
GET /v1/compliance/apps/sessions/remote/{session_id}/messages
```

He asks a colleague in IT to replace `{session_id}` with the identifier and make the request. The response is the transcript of that one Cowork session. This endpoint covers sessions started on claude.ai web or mobile, and Anthropic announced it in beta on August 3, 2026. To list those sessions rather than read one, the Compliance API offers `GET /v1/compliance/apps/sessions/remote`.